**What cleanup applies no matter which migration option I pick?**

*I haven't decided between moving everyone to Claude Enterprise and letting Claude Desktop users switch. Which policy steps are common to both?*

Three steps apply either way. Remove `requireCoworkFullVmSandbox`, which Claude Enterprise enforces and which makes the migration wait; if your organization needs tasks to run only in the VM sandbox, ask your Anthropic account team before migrating. Review the `allowedWorkspaceFolders` list before you keep it or copy it over from a bootstrap server. Leave the remaining keys as they are.

One default to note: desktop extensions are on in Claude Enterprise unless you set `isDesktopExtensionEnabled` to `false`.